`ant profile activate default` switches Claude's `ant` CLI back to the `default` profile, the right step after admin work if `default` was active beforehand. The active profile, used by commands that name no profile, is common to all of your shells. Once you sign in under `--profile admin`, clients elsewhere that rely on it can run as an admin until you switch. Environment variables behave differently: the `unset` and `export` edits affect only their own shell. Close it, or unset `ANTHROPIC_AUTH_TOKEN` and restore `ANTHROPIC_API_KEY` if you use one.

```bash
ant profile activate default
```